Farida coordinates a multi-day virtual summit. She wants a tool that reads and changes records of what guests did, both for the summit as a whole and for each individual talk. Her developer needs to know whether the two levels share permissions.

They are separate. The Attendee Actions table for Zoom Events, in the granular OAuth scopes reference of the Zoom plugin for Claude (anthropics/knowledge-work-plugins), gives each endpoint its own granular scope, or permission string. At the event level, listing attendee actions uses `zoom_events:read:list_attendee_actions` and updating them uses `zoom_events:update:batch_attendee_actions`. At the session level, listing uses `zoom_events:read:list_session_attendee_actions` and updating uses `zoom_events:update:batch_session_attendee_actions`.

Each of the four also has an `:admin` variant, such as `zoom_events:update:batch_session_attendee_actions:admin`. A tool that lists and updates at both levels touches all four endpoints.